Calls to GitHub succeed, yet every attempt by a museum's catalog agent to fetch images from an archive's website ends in `403`. The failures began after the museum's developer turned on secret swapping for self-hosted Claude Managed Agents.

The refusal fits the behavior of the egress gateway, `cma-egress`, a proxy that stands between sandboxes and the internet. With it on, sandboxes have no other way out, and it connects only to hosts in the server's `egress.allowed_hostnames` setting. A request to a host outside that list is refused with a `403` error.

The developer adds the archive's exact public hostname to the list, since wildcards aren't allowed, along with every other host that the agent's commands download from. The change then has to be applied: `docker compose up -d` on Docker Compose, or the procedure for applying a change to the settings file on Kubernetes.